Zingage is an AI agent platform built for 24/7 automated operations at home-care agencies. Per Anthropic's Founder's Playbook, it relies on two Claude capabilities. Structured tool calling lets it orchestrate across an EMR (electronic medical record system) and multiple communication channels while safeguarding PHI (protected health information). Contextual reasoning lets it build agents that can give nuanced, patient-tailored outcomes rather than pattern-matching to the most common response.